**`thinking: {"type": "enabled"}` on models with preserved thinking**

The setting `thinking: {"type": "enabled"}` returns a 400 error on Claude models with preserved thinking: Claude Fable 5.2, Mythos 5.2, Fable 5.1, Mythos 5.1, Opus 5.6, Opus 5.5, Sonnet 5.6, Sonnet 5.5, and Haiku 5.5. When you move a conversation to one of them, send the adaptive type:

```text
thinking: {"type": "adaptive"}
```

Omitting `thinking` also gives adaptive thinking on these models. If your requests use `"disabled"` or `"between_tools"`, confirm that the new model accepts that type.